Delete Service Account Workspace Member (`DELETE /v1/organizations/workspaces/{workspace_id}/service_accounts/{service_account_id}`), one of the Claude API's beta organization endpoints, accepts one kind of credential: an OAuth access token carrying the `org:admin` scope. Such a token has two origins. One is the login command below, and the other is a workload identity federation (WIF) rule.

```bash
ant auth login --scope org:admin
```

An Admin API key does not work for removing a service account from a workspace.